`contextualized_embed()` is the method for Voyage AI by MongoDB's contextualized chunk embedding models, used instead of `embed()`. These models return chunk-level vectors that capture full document context without manual metadata augmentation. `voyage-context-4` is optimized for general-purpose and multilingual retrieval quality, and `voyage-context-3` is its previous generation. Both offer embedding dimensions of 1024 (default), 256, 512, or 2048. Their 120,000-token context length applies when `enable_auto_chunking` is `true`; otherwise all inputs together can't exceed 32,000 tokens.